**Temperature**

Temperature is a parameter that controls the randomness of a model's generation. That definition is the core concept in one graded question from the evaluation output of the Claude Cookbook's Retrieval Augmented Generation guide (July 2, 2024). The generated answer elaborated on what higher and lower temperatures do, and the judge, Claude 3.5 Sonnet, marked it correct because its fundamental meaning matched the reference answer.